Borrowed values deserve a check before the first Argo CD sync of a Claude Enterprise MCP tunnel. An earlier install using the **Your own CA** option finishes its deployment with the skip setting turned on, and reused values can carry that over. For the new Application's first sync the setting has to be off: if the values under `helm.valuesObject` contain `setup.skip: true`, change it to `false`, and then sync.